A fleet-maintenance company is moving its mechanic's assistant from Amazon Bedrock to Microsoft Foundry. The engineer in charge has a function that decides which declined requests count toward cost, and she has blocked out a day to rewrite it for the new provider.

The day is not needed. The billing rules for Claude refusals (declined requests) and fallback (retries on another model) apply on every platform. They are listed as stable on:

- Claude API
- Amazon Bedrock
- Amazon Bedrock (bedrock-runtime)
- Claude Platform on AWS
- Claude Models on Google Cloud (Anthropic managed)
- Claude Models on Google Cloud (Google managed)
- Microsoft Foundry

Her logic carries over: a refusal partway through a response is billed, one before output depends on `stop_details.category`, and a retry is a separate charge. The billed categories can change.